**Q: I maintain a plugin on an official marketplace. What will my events be called when Claude Code's telemetry mod records them?**

They go under your plugin's own name. Your event `<event>` is sent as a built-in's `<name>__<event>` is, your feature `<feature>` is marked as `plugin_<name>__<feature>`, and every row carries your id, `<plugin>@<marketplace>`, as `pluginId`.

The `telemetry` mod derives `<name>` from the first half of the id: lowercased, with its words of letters and digits joined by one `_`, and cut at 48 characters. Where it has no such words, the name is `unnamed`. For a plugin whose id starts `Code-Helper@`, `<name>` is `code_helper`, so a feature called `export` is marked as `plugin_code_helper__export`.